Mei-Ling writes a setup script that sends one-shot prompts to Claude Code with no person at the keyboard. One of those prompts is meant to pull in an add-on, and the script's log shows this line:

```text
/plugin isn't available in this environment
```

The message means that `/plugin` was typed somewhere it can't run. In Claude Code, `/plugin` is a command for a running session, where it opens an interactive panel. Non-interactive mode with `claude -p`, which her script uses, is one place where it is unavailable, and the Agent SDK is another. For a script, the suitable command is the shell form, which installs a plugin from a marketplace (a catalog of plugins) without starting a session:

```shell
claude plugin install <plugin>@<marketplace>
```